**Decision guide: acting on `stop_reason` in a streaming Claude tool runner (TypeScript)**

`stop_reason` records why a turn ended. In a Claude Messages stream it arrives in the `message_delta` event, along with usage. When you iterate the beta tool runner (`client.beta.messages.toolRunner` with `stream: true`), read it once per turn from the assembled message:

```typescript
const message = await messageStream.finalMessage();
const hasToolUse = message.content.some((b) => b.type === "tool_use");
```

Then choose by the reason and by whether the turn carries a tool call.

| `message.stop_reason` | Tool call in the turn? | What to do |
| --- | --- | --- |
| `tool_use` | Yes | Let the runner continue. |
| `pause_turn` | Either | Do not treat it as a stop; from SDK 0.121.0 the runner resumes it. |
| `refusal` | Either | Stop. |
| `schema_enforcement_failed` | Either | Stop. |
| Any other value, such as `max_tokens` | Yes | Stop before the tools execute. |
| `max_tokens` | No | Nothing; the truncated text is returned. |

The row for other values with a tool call matters most. An input that was cut short can still look valid to the schema, so validation alone will not block it. Versions of `@anthropic-ai/sdk` older than 0.121.0 go ahead and run the tools from such a turn, which makes your check the thing that prevents it.

The same version number governs pauses. Automatic resumption of `pause_turn` by the runner begins with 0.121.0, so confirm the installed release before relying on it.